`"type": "document"` marks the content block that delivers a PDF to Claude in a Messages API request. Inside the block, the `source` field says where the PDF comes from: a URL, base64-encoded data, or a `file_id` obtained by uploading to the Files API. Not every platform offers all three kinds, so the platform in use decides which ones are open. This block, written as a Python dictionary, uses a URL source:

```python
{
    "type": "document",
    "source": {
        "type": "url",
        "url": "https://assets.anthropic.com/m/1cd9d098ac3e6467/original/Claude-3-Model-Card-October-Addendum.pdf",
    },
}
```